A member who wonders which models the router chose for their own conversations in unified Claude can check a 30-day view. It counts how many of their chats ran on Auto, the beta model router for Enterprise plan organizations, and shows what was picked. Member analytics has to be on for the information to appear, and the place to find it is Settings > Usage.